**We're setting up the commercial-legal plugin for the first time. Does the onboarding ask what our people should do once an NDA review is finished?**

It does. The plugin, in Anthropic's claude-for-legal repository, runs a cold-start interview on first use to learn how the team works. According to its nda-review skill, the interview asks: "When someone finishes an NDA triage, what do you want them to do with the output? I'll add that as a standing instruction at the end of every review." The team's answer becomes that standing instruction. The skill calls it the closing action, and its examples include forwarding the output and the NDA to a contracts manager.